**Q: Some rows from my `ant` list command show every field even though I passed `--transform`. No error, either. Is that a bug?**

It's the intended behavior. In the `ant` CLI for the Claude API, `--transform` applies a GJSON path to each item of a list or a stream. If the path matches nothing in a particular item, the CLI prints that item in full and the command doesn't fail. A misspelled field shows the effect:

```bash
ant models list --transform idd --format jsonl
```

Items with no `idd` field print whole. A script therefore can't count on a failure to reveal a bad path on lists or streams. The outcome differs for a response body, meaning a single-resource command or a list with `--format raw`, where no match produces an error and exit code 1.